**The `status` field can't identify a progress update**

The `status` of a `tool_result` block carries the state of an async tool call on the Claude Messages API. The first answer to a slow call has `status: "running"`. A later progress update, which delivers new output while the work continues, has that same value. Code that adds results to `messages`, such as `add_results` in the sample Python loop, still has to treat the two differently. It needs some signal other than `status` to know which kind of result it holds.